Craig Falls is Head of Quantitative Research at Jane Street, a global trading firm. In Anthropic's case study on the firm, he commented on how easy Claude Fable 5.1 is to follow during extended work. His words were: "While prior models became hard to follow the longer they worked, Fable 5.1 remains readable over long, multi-step tasks."